The `HSM` Cloud KMS key that the Terraform setup file creates encrypts your Google Cloud bucket for Enterprise Frontier Safeguards (beta) customer-owned storage. Three actions on it leave the bucket's objects unreadable: disabling the key or any of its versions, destroying the key or its versions, and removing the grant that gives Cloud Storage use of the key. Separately, the bucket's default key has to stay as the file set it.